Windsor.ai for Search Ads, a plugin for Claude, covers more platforms for reporting than its listing names for edits such as keyword, budget and bid changes. Reporting spans Google Ads, Microsoft Ads and Yahoo! JAPAN Ads. The edits are listed for Google Ads and Microsoft Ads: adding and removing keywords and negative keywords, and setting budgets, bids and bidding strategies.